`/dd-prep`, a slash command in the private-equity plugin of Anthropic's anthropics/financial-services repository, directs Claude to a skill named `dd-meeting-prep`. After loading that skill, Claude is to generate three things for a diligence meeting or expert call: targeted questions, benchmarks, and red flags to probe. The instruction in the command file reads:

```
Load the `dd-meeting-prep` skill and generate targeted questions, benchmarks, and red flags to probe.
```

The repository's README states that outputs are staged for human sign-off and that users are responsible for verifying them.